`axt-verify run` is the command to schedule when verifying the Access Transparency transparency log, a beta part of Claude Platform. It takes the organization UUID through `--org` and a state file path through `--state`. The Compliance Access Key comes only from the `ANTHROPIC_COMPLIANCE_ACCESS_KEY` environment variable, and `axt-verify` never reads it from a flag or a file.

```bash
export ANTHROPIC_COMPLIANCE_ACCESS_KEY="<your Compliance Access Key>"
axt-verify --org 25f6429a-3293-49bf-afed-cb312911554b \
  --state /var/lib/axt-verify/25f6429a-3293-49bf-afed-cb312911554b.state \
  run
```

Schedule it at least daily. Running it hourly is reasonable.